**I finished the setup interview for the corporate-legal plugin last month, and our positions have shifted since. Am I stuck with those answers?**

You aren't. The practice profile that Anthropic's Corporate Counsel Plugin (`corporate-legal`) writes during setup is not static, and it improves as you use the plugin. It lives here:

```
~/.claude/plugins/config/claude-for-legal/corporate-legal/CLAUDE.md
```

You can change it in three ways: re-run setup, edit the file directly, or tell a skill to record a new position. Setup is the cold-start interview:

```
/corporate-legal:cold-start-interview
```

The plugin also points out gaps as you work, since skills tell you when an output used a default that you should tune.